To keep long test runs from crashing, a developer of a Claude-powered museum audio-guide writer made her Python script fill in zero whenever a value was absent. The runs now always finish, but several successful rows carry blank token counts and zero latency that nobody noticed.

Her script is an eval runner: it sends each test input through the Claude application and records a result row. A runner should fail loud when a required field is missing on a successful case, which means raising an error and not writing the row. Silent defaults make bugs look like results. A check before each write does it:

```python
def check_row(row):
    for field in ("cost_usd", "latency_s", "usage"):
        if not row.get(field):
            raise ValueError(f"missing required field: {field}")
```

She calls `check_row` on each successful case and removes the zero fallback.